"Do I have to subclass something or register a plugin?" wonders a developer whose fleet-maintenance chatbot logs its eval runs through an in-house test runner. The goal is to see those runs in the hillclimb eval report.

Nothing of the kind is needed. Hillclimb reporting has two parts: an adapter, which reads whatever the run directory looks like, and a renderer, which produces `report.html`. The sole contract for an adapter is this:

```
adapter.load(path) -> dict
```

It takes a path and returns a dict that matches the hillclimb state schema (v2). The renderer has no opinion about where the data came from, so output from the in-house runner is treated like any other. At the top level the dict needs `metrics`, `variants` (baseline first) and `examples`. The renderer shows the optional fields that are present and hides the ones that are absent.